**Q: Which models give me the million-token context in Claude Code on Google Cloud's Agent Platform without extra setup? And can I go smaller?**

In Claude Code on Agent Platform (formerly Vertex AI), these models run with the 1M token context window by default, with no `[1m]` suffix on the model ID:

- Fable models
- Sonnet 5 and later
- Haiku 5.5
- Opus 4.7 and later

To keep a 200K window instead, set this variable (Bash or Zsh):

```bash
export CLAUDE_CODE_DISABLE_1M_CONTEXT=1
```

Opus 4.6 and Sonnet 4.6 aren't in this group and need their `[1m]` variant. Before Claude Code v2.1.287, the Fable models and Opus 4.7 and later defaulted to 200K.